**Q: I'm new to switching models mid-chat. If `claude-mythos-5-2` takes over a conversation, does it see the earlier model's reasoning or begin without it?**

Usually it sees it. On the Claude API, a model's reasoning is carried in the thinking blocks of earlier turns. A switch into Claude Mythos 5.2 or Claude Fable 5.2 from most models keeps that reasoning. Switching between Claude Fable 5.2 and Claude Mythos 5.2, in either direction, keeps it too.

Two starting models behave differently: Claude Sonnet 5.6 and Claude Opus 5.6. If the conversation was running on either one, moving to Claude Mythos 5.2 or Claude Fable 5.2 drops the reasoning. Check which model produced the earlier turns before counting on the handoff to preserve its thinking.